No real question is needed when pre-warming the Claude prompt cache with `max_tokens: 0`, since the text in the user turn goes into the model and receives no reply. The one condition on that text is that it holds something other than whitespace, so a string of spaces does not qualify while `"warmup"` does. This stand-in turn is called the placeholder user message.